For developers and engineering teams who want an AI agent to help with the four stages of planning, writing, debugging and reviewing code, the Claude marketplace on claude.com carries a product built for that work. It appears there under the category "Agentic Engineering Platform" with the note "Powered by Claude." The product is Kilo by Anaconda, an AI coding agent.